**Q: I pasted a long investigator's brochure and our Phase 1 results into my first message to the clinical-trial-protocol skill. Does all that get lost once it moves past the intake questions?**

The skill has a field for keeping it. The clinical-trial-protocol skill in Anthropic's anthropics/healthcare repository tells Claude to capture substantial documentation or detailed information from the user's initial prompt in `initial_context`, a field of `waypoints/intervention_metadata.json`. Its purpose is to preserve rich context for later phases of protocol development. An investigator's brochure and preliminary data such as Phase 1/2 results are among the skill's examples of such material.

The field is conditional. If a user gave only brief answers to the core questions, Claude is told to omit `initial_context` or set it to an empty string.